When a connector action in Slack needs someone's approval, Claude Tag can ask that person rather than refuse the action. The request is private, and everyone else sees nothing beyond the fact that Claude is waiting on them. The Claude Code 2.1.300 changelog added this as a card in Slack threads with two choices, Allow once / Deny.